**Structured outputs for API response bodies**

Structured outputs are a Claude API feature that constrains the shape of Claude's answer. The developer includes a JSON schema in the request, and Claude's response follows that schema. A schema here means a description of which fields the JSON contains and what type each field has.

One job this feature fits is producing text that has to look like an API response. When Claude's answer is meant to be a JSON response body, with fields such as a status, a payload and a list of errors, structured outputs are the Claude Platform feature to reach for.

In the Anthropic Python SDK, the schema is written as a Pydantic class instead of raw JSON. The class inherits from `BaseModel` and is handed to `client.messages.parse()` through the `output_format` argument:

```python
from pydantic import BaseModel

client = Anthropic()


class Payload(BaseModel):
    message: str


response = client.messages.parse(
    model="claude-opus-5-6",
    max_tokens=1024,
    output_format=Payload,
    messages=[{"role": "user", "content": "Write a short success message."}],
)

print(response.parsed_output)
```

Two names in this listing do the work. On the way in, `output_format` carries the class that defines the schema. On the way out, `response.parsed_output` holds the parsed structured result. The remaining arguments name the model (`claude-opus-5-6`, which supports structured outputs), set `max_tokens` to 1024 and supply the conversation in `messages`.